**Q: I've got a Max subscription, so I should be able to just open Claude Duet and start using it, right?**

Not automatically. Max is one of the eligible plans, but access to the Claude Duet research preview is by waitlist. When Anthropic announced the preview on October 21, 2026, it listed the account type as individual and named three plans: Pro, Max, and Ultra. The waitlist starts with subscribers in the US. Claude Duet is the app in which Claude works as a proactive agent, and an individual Max subscriber has a qualifying plan for it, with entry still coming through the waitlist.